# How to create the Intune app-protection policy for Claude for Intune

Claude for Intune is a managed version of Claude for iOS, available on the Enterprise plan for devices running iOS or iPadOS 18.0 or later. It signs employees out when no Intune app-protection policy applies to them, so build the policy before anyone signs in.

1. Open the Microsoft Intune admin center and select "Apps" in the left navigation panel.
2. Under **Manage apps**, select "Protection."
3. Click "+ Create" and choose "iOS/iPadOS."
4. Enter a Name in the **Basics** tab and click "Next" to reach **Apps**.
5. Set **Target policy to** "Selected apps," then click "+ Select custom apps." You can't search for the app, because Microsoft's list of protected apps doesn't include it yet.
6. Type the bundle ID `com.anthropic.claudeforintune`. Select it so that it appears under **Selected Apps**, then click "Select."
7. Confirm that the bundle ID now shows under **Custom apps** and click "Next."
8. Configure Data protection, Access requirements and Conditional launch as needed.
9. In **Assignments**, pick a user group that includes everyone who will use the app. App-protection policies can't target device groups. Keep the policy applicable to unmanaged devices too, and check that no excluded group removes an intended user.
10. Review and create.

Allow about 30 minutes for the policy to reach employees, then ask one employee to sign in before you announce the app to everyone else. To check the result, go to "Apps," then "Monitor," then "App protection status." That employee should have Claude for Intune listed with your policy applied.